**Async tools and confirmation order in Managed Agents**

Async tools change how waiting works in a Claude Managed Agents (beta) session. While one tool call waits for your `user.tool_confirmation`, the event that allows or denies it, the agent's other work can continue. Approvals can also take effect out of order: a call that you allow can start even though an earlier call is still waiting for its answer.